SEP-414, the Model Context Protocol (MCP) proposal created on 2025-04-25 to document OpenTelemetry trace context propagation, points to a counterpart outside MCP. The Agent Client Protocol (ACP) has equivalent documentation changes, found in pull request agentclientprotocol/agent-client-protocol#297. Readers comparing how the two protocols describe trace context propagation can set that ACP change beside SEP-414.